**How much cached conversation is lost after an async tool fix**

Rewriting tool results in a Claude Messages API conversation has a cost that depends on what changes. If only `messages` are edited so that each async call has one final result, the invalidated part begins at the earliest message you changed. Taking the wait tool out as well moves that point back to the very beginning. Conversations whose responses include thinking blocks carry a second risk, a failed prefix check. The loss of cached content is prompt cache invalidation.